Working from a rented lab in the United States, Imani develops a data-cleaning tool on a self-serve Claude API account. The card that she pays with is registered to a business partner's office elsewhere, and she needs her own company's location used for billing. She has read about VAT certificates and worries because she has none.

The VAT registration certificate is what non-US customers supply. US customers who want a billing address different from their payment method address verify their primary business location with state of incorporation, business license or tax ID documentation.

Imani's self-serve account (usage tiers 1-4) ties the billing address to the payment method, so she contacts Anthropic's Support team and supplies that documentation. Once Support has verified the address, it won't automatically update when she changes payment methods.